**Briefing: The Azure plugin for Claude**

The Azure plugin is listed in the Claude plugin marketplace on claude.com, at claude.com/marketplace/plugins/azure. Its listing opens with the line "Transform Claude into an Azure expert," and the rest of the description explains what the plugin contains and what it is meant to let Claude do.

*Components.* Two parts are integrated in the plugin. One is the Azure MCP server, and the other is a set of specialized Azure skills. The listing gives the purpose of this combination as helping Claude "move beyond generic advice."

*Tasks.* According to the listing, the plugin enables Claude to perform real-world tasks, and it names four of them:

1. Listing resources
2. Validating deployments
3. Diagnosing infrastructure issues
4. Optimizing costs

*Coverage.* The listing states that these tasks extend across 50+ Azure services. It gives that figure as a total and does not name the individual services.

*Adoption.* The marketplace page showed an install count of 7,462 for the Azure plugin.

The description of Claude as an Azure expert, the four tasks and the 50+ figure are all claims made by the plugin's own marketplace listing.